# Answering a help request: "My key is set, so which workspace does `ant` use?"

A developer on zsh wrote in after creating a service account key in the Claude Console. The key is scoped to the whole organization, and she wants to call Claude with the `ant` CLI. This is the reply.

Start by putting the key where `ant` looks for it, the `ANTHROPIC_API_KEY` environment variable. Keys come from https://platform.claude.com/keys/api-keys and begin with `sk-ant-api03-`. On zsh, append the export to your startup file and reload it:

```bash
echo 'export ANTHROPIC_API_KEY=sk-ant-api03-...' >> ~/.zshrc
source ~/.zshrc
```

Bash users run the same two lines against `~/.bashrc`. Windows users run `setx ANTHROPIC_API_KEY "sk-ant-api03-..."` and then open a new terminal, since the change doesn't take effect until they do.

Because yours is an organization-scoped key, you also have to say which workspace the command runs in. That applies to personal keys with organization scope as well as service account keys. The value must be an ID in the `wrkspc_...` form. You can export `ANTHROPIC_WORKSPACE_ID`, which the CLI reads with no extra step, or add the flag to the command:

```bash
ant messages create \
  --workspace-id wrkspc_01... \
  --model claude-opus-5-6 \
  --max-tokens 1024 \
  --message '{role: user, content: "Hello, Claude"}'
```

If a call seems to use the wrong credential or land in the wrong workspace, run `ant auth status`. It names the credential source the CLI selected, which is one of the API key variable, OAuth sign-in, federation, Google Cloud, or a profile. It also prints the active profile, the workspace that the active token is scoped to, and the paths of the configuration directory.